Getting a Go language server ready for Claude Code involves installing gopls and then checking the PATH. The Go toolchain handles the install with one command:

```bash
go install golang.org/x/tools/gopls@latest
```

The PATH must also include `$GOPATH/bin`, or alternatively `$HOME/go/bin`. Both steps come from the installation instructions of the gopls-lsp plugin, which Anthropic keeps in its claude-plugins-official repository.